**The `prompt-audit` subcommand of the `/claude-api` skill**

`prompt-audit` is a subcommand of the `/claude-api` skill that examines the prompt surface (prompts, skills and tool descriptions) for dated patterns in the text. It produces a report and a proposed diff. Within the skill's `cost-optimize` workflow it runs as one of the input-token levers, and its output is folded into that workflow's deliverables. It can be skipped when the prompt surface is small and was audited recently.